**When to refresh a Zoom token or request a new S2S token**

Refreshing the access token, or requesting a new server-to-server (S2S) token, is the fix for one specific Zoom REST API failure. That pairing of remedy and failure comes from the Zoom plugin, a partner-built Claude plugin in Anthropic's knowledge-work-plugins GitHub repository, whose troubleshooting file `common-issues.md` covers token expiry. The message from Zoom that calls for either step is `Access token is expired`.